Each Monday, Fatima spends the morning on the same maintenance loop for her open-source project: search the code, make changes, run the test command, and fix what broke. She wants to hand the loop over from start to finish.

In the Claude Agent SDK, full automation comes from five tools together: `Read`, `Edit`, `Bash`, `Glob` and `Grep`. The smaller sets stop short of it, as `Read`, `Glob` and `Grep` cover read-only analysis, and `Read`, `Edit` and `Glob` cover analyzing and modifying code. `Bash` adds terminal commands.

Fatima can pre-approve all five in Python:

```python
options = ClaudeAgentOptions(
    allowed_tools=["Read", "Edit", "Bash", "Glob", "Grep"],
    permission_mode="acceptEdits",
)
```

That list grants approval without setting a boundary, so other tools can still be called, subject to the permission mode. To limit the built-in tools to these five, she passes the set as `tools`.